**Keeping a classifier note tied to rewritten output in Claude Code**

A note to the auto mode classifier about replaced tool output belongs in the same hook response as the replacement. That ties the two together: should Claude Code reject the rewrite, or a different hook's rewrite supersede it, the note is dropped too. A standalone note behaves differently and reaches the classifier even if some other hook changes the output. In a Claude Code `PostToolUse` hook, the note is `classifierContext`, which requires v2.1.236 or later, and the replacement is `updatedToolOutput`.